**What kind of app registration does Claude Desktop's bootstrap PKCE sign-in need? We already made one for gateway SSO.**

Reuse it, since the registration is identical to the one for gateway single sign-on. If you were starting fresh, you would register a native or public application in your identity provider, with a loopback redirect URI and no client secret. PKCE mode is the one where Claude Desktop signs users in through your OIDC provider before fetching configuration from your bootstrap server.

On Microsoft Entra ID, confirm that the registration also has an **Application ID URI**. Go to App registration → **Expose an API** → **Set** and accept the default `api://CLIENT_ID`. Without it, the `CLIENT_ID/.default` scope that the app requests does not resolve.